At a chain of garden centers, after-hours incidents go to an outside firm whose staff use their own email addresses. The developer applying to Anthropic through a Claude-based ticketing vendor plans to list that firm's address as the emergency contact.

The address won't qualify. An application from a vendor's link, whether for zero data retention or Enterprise Frontier Safeguards (EFS, in beta), asks for a security contact who is reachable 24/7, and that contact has to be on the company's email domain. The developer should ask the Security team for someone who meets both conditions.

The applicant has a personal item to prepare as well: a government ID and a selfie. These are needed only if the applicant hasn't yet verified their identity in the Verification Portal, Anthropic's site for applying to programs.